An agent still built on Claude Opus 4.6 or Claude Opus 4.7 can have its history condensed into a summary at a point the application selects, provided it runs on Claude Models on Google Cloud (Anthropic managed or Google managed) or Microsoft Foundry (hosted on Anthropic). The same holds for Claude Opus 4.8, Claude Opus 5, Claude Opus 5.5 and Claude Opus 5.6 on those platforms. The mechanism is on-demand compaction, a Messages API beta enabled with the `compact-2026-09-04` header.